Pressmaster, a thought leadership content startup, described running a split-model approach in Anthropic's case study. Claude Sonnet 4.6 handled the bulk of content generation and reasoning. Claude Opus 4.6 took the heavier reasoning tasks, which included research agents, workflows that combine multiple datasets, and anything where structured analysis under complexity was the constraint. Each model was therefore assigned a different kind of work within the same product.